**Inline comments in the diff view**

Inline comments let you give feedback on specific lines in the diff view of a Claude Code cloud session. Hover over a line and a **+** appears beside its line number. Click it to open a comment box, type the feedback and press Enter. Claude receives the comments when you send your next message in the chat, and it sees each one together with its location.